**No `input_schema` for web search and web fetch**

*First week with the Claude API. My `get_weather` tool has a name, a description and an `input_schema`. What description and schema do I write so Claude can search the web and open pages?*

You write neither. A name, description and JSON Schema are required for user-defined tools, the ones that your own code executes. Web search and web fetch are server-side tools, and each is declared in the `tools` array with just a type and a name:

```json
{
  "tools": [
    { "type": "web_search_20260318", "name": "web_search" },
    { "type": "web_fetch_20260318", "name": "web_fetch" }
  ]
}
```

The `type` value identifies the tool version, here `web_search_20260318` and `web_fetch_20260318`, and the names are `web_search` and `web_fetch`.